Two students in a civil rights clinic disagree over lunch. Each lost a federal civil case this month, yet one calendared the appeal about a month out and the other about two months out. Can both be plausible?

They can, depending on who the parties are. Anthropic's legal-clinic plugin (Claude for Law School Clinics) carries federal plausibility bands, rough windows that are always loaded alongside any state's bands. They put a federal civil notice of appeal at about 30 days after judgment entry, citing FRAP 4(a)(1)(A). The figure is 60 days if the US is a party, citing FRAP 4(a)(1)(B).

The longer date fits only if the US is a party to that student's case. Both should recompute against the cited rule, because the bands are not holdings and the citations are marked `[model knowledge — verify]` unless the supervisor has replaced them.